Troubleshooting the Claude Security GitHub Action starts with the run's error annotations, the job summary and the failed step's log. If these give no reason, upload the session's record, `${{ runner.temp }}/claude-execution-output.json`, as an artifact in a last step under `if: always()`. Do that, or turn on step debug logging, only in a private test repository. The record can hold a credential from your code, so do not print it, and delete it after use.